An operations engineer adapts riv2025-long-horizon-coding-agent-demo, Anthropic's archived re:Invent 2025 repository, and trims the container's start command to a plain Python call. Afterwards, the log console stays empty.

The original Dockerfile CMD does two things. It copies the prompts and the scaffold template (the pre-configured React and Vite starter) to the workspace, and then it runs:

```
opentelemetry-instrument python bedrock_entrypoint.py
```

The repository's onboarding guide calls the `opentelemetry-instrument` wrapper critical. Without it, AWS Distro for OpenTelemetry (ADOT), which handles delivery to CloudWatch, does not capture Python `logging` output, and no CloudWatch logs appear. The fix is to put the wrapper back in front of `python bedrock_entrypoint.py`.